**I'm writing the UI half of my first MCP App, and I can't work out which transport to pass when connecting so that it runs in Claude. What should it be?**

Pass none. In the app itself, call `App.connect()` from the MCP Apps SDK without a transport argument. The SDK detects which host the app is running in and picks the transport for you. An MCP App is interactive UI that your MCP server renders inside a conversation, and leaving the argument out is part of how one codebase runs in Claude and in other hosts that support MCP Apps. The server-side counterpart is registering tools with `registerAppTool()` and resources with `registerAppResource()`, which generate each host's metadata.